**`confirm` on the computer toolset: what it receives**

`confirm` is the callable that approves or refuses each call on the computer toolset, in beta in the Claude Python and TypeScript SDKs. For a computer call it gets the tool and that tool's input. It doesn't get the screen. As a result, the information passed to `confirm` can't tell you what a click at a given point does, even when that `left_click` completes a purchase or sends a message.